**What the next plan says after an out-of-band delete or archive**

Remove an object behind Terraform's back, by deleting or archiving it, and the Anthropic Terraform provider usually responds with a warning that it no longer exists plus a proposal to create it again. The credential can change that result. For federation resources, service accounts, and workspace service accounts, the plan returns an error if you run it with a login or federation profile that doesn't hold the `org:admin` scope.